**Q: So I've got the Claude Cookbook zoom tool working nicely on one chart, but now I want to send three charts together. How does Claude tell me which one it wants a closer look at?**

The Python recipe's `zoom` tool schema already covers this with an optional integer property, `image_index`. It selects the image to zoom into, counting images in the conversation from 0, so your three charts are 0, 1 and 2. The property is not among the required ones (`x1`, `y1`, `x2`, `y2`), and its description tells Claude to leave it out when there is only one image:

```python
"image_index": {
    "type": "integer",
    "description": "Which image to zoom into, counting images in the conversation from 0. Omit when there is only one image.",
},
```